`session_id` and `resource_id` are the two path parameters of the Claude API's Delete Session Resource endpoint, a beta endpoint for Managed Agents. Both are strings. `session_id` identifies the session, and `resource_id` identifies the resource to delete from it. They fill the two placeholders in the URL:

```
DELETE /v1/sessions/{session_id}/resources/{resource_id}
```

The endpoint has no other path parameters.